**Claude Code Dev Container Feature**

The Claude Code Dev Container Feature installs Claude Code into any dev container, which is an isolated environment that runs as a Docker container. Its settings work with every tool that supports the Dev Containers spec, for example VS Code, GitHub Codespaces or JetBrains IDEs. One part depends on the editor: opening the container in VS Code or Codespaces also adds the Claude Code VS Code extension. Other editors ignore that part of the feature.